Not everything mentioned in a clinical note is a billable service for that encounter. A result cited from a prior date stays off the list, and so does a service that was only planned and not carried out. Items that a procedure's global package already bundles are excluded as well. These three exclusions close Step 1, the service-listing step, of `procedure-coding`, Anthropic's skill for CPT and HCPCS Level II coding in the anthropics/healthcare GitHub repository.